To check error handling for silent failures in a pull request, the aspect to request is `errors`; for test coverage quality and completeness, it is `tests`. Comment accuracy and maintainability fall under `comments`, a general review against project guidelines under `code`, and simplification for clarity and maintainability under `simplify`. Type design and invariants are covered by `types`, if new types were added. Requesting nothing gives the default, `all`, which runs every applicable review. These keywords are the review aspects of `/pr-review-toolkit:review-pr` in the PR Review Toolkit plugin.